**Q: What can Kodif's autonomous agents actually do, and how does a support team set one up?**

Kodif, a customer support automation platform, uses Claude in Amazon Bedrock to power autonomous customer service agents that handle complex workflows such as refunds and cancellations. Anthropic's case study says support teams build these automations by writing instructions in natural language. The automations interact with multiple tools, Shopify being the named example, while keeping a consistent brand voice. Every automation also includes detailed reasoning for its decisions, which makes the AI's actions transparent and lets a team debug them.